# Worked example: does compaction survive a model upgrade?

A travel-planning assistant runs long chats on Claude Sonnet 5.5 through the Messages API on Amazon Bedrock. It depends on threshold compaction (beta), which summarizes earlier turns when input tokens reach a trigger. The team wants to evaluate other models.

**Starting point.** Claude Sonnet 5.5 is listed for threshold compaction on Amazon Bedrock and also on the Claude API, Amazon Bedrock (bedrock-runtime), Claude Platform on AWS and Claude Models on Google Cloud (Anthropic managed). The same five platforms list Claude Sonnet 5, Haiku 5.5, Opus 5.5, Opus 5, Opus 4.8, Opus 4.7, Fable 5.1 and Fable 5. Switching among these needs no platform change.

**Candidate 1: Claude Sonnet 5.6.** Amazon Bedrock, meaning the listing that is not bedrock-runtime, omits it. The other four platforms list it, so the upgrade requires a move, for example to bedrock-runtime. Claude Opus 5.6, Fable 5.2, Opus 4.6 and Sonnet 4.6 follow the identical pattern.

**Candidate 2: Claude Mythos Preview.** The Claude API alone lists it, for the Messages API as well as Managed Agents. That platform has the widest list, which also covers Claude Mythos 5.2, 5.1 and 5.

**A rejected shortcut.** One engineer proposed answering with Claude Opus 5.5 while a cheaper model such as Claude Haiku 5.5 writes the summaries. Threshold compaction offers no such option, because the model in the request does the summarizing. Any upgrade changes the summarizer too.

**What the upgrade leaves in place.** The assistant defines `tools` for flight searches. The second current limitation of threshold compaction, that it might fail when `tools` are defined, still has to be handled after the switch.